# Worked example: a heavy month on Claude Max

Priya is an individual Claude Max subscriber who expects to go far past her plan's included limits this month. She intends to cover the extra use with usage bundles, which are usage credits bought in advance at a discount.

**The price list.** A $50 bundle costs $45 (10% off), a $250 bundle costs $200 (20% off), and a $1000 bundle costs $700 (30% off). Prices and plans are subject to change at Anthropic's discretion.

**The ceiling.** Individual Pro, Max, and Ultra subscribers can buy up to $2000 worth of discounted bundles per month. Priya may buy as many bundles as she likes in the same month, provided their combined value stays within that figure.

**Three ways to reach $2000 in value:**

| Purchase | Value | Total paid |
| --- | --- | --- |
| Two $1000 bundles | $2000 | $1400 |
| Eight $250 bundles | $2000 | $1600 |
| Forty $50 bundles | $2000 | $1800 |

All three routes end at the same monthly limit, yet two large bundles cost $400 less than forty small ones. She could also mix sizes: one $1000 bundle and four $250 bundles add up to $2000 in value for $1500.

**Past the ceiling.** Suppose Priya buys the two $1000 bundles, spends the whole balance, and still has work left. Reaching the monthly purchase cap does not stop her from using usage credits. The additional usage is billed at standard usage credit rates, with no discount.